**Q: Weird one: `served_version_pinned` flipped to `true` on a company plugin in Claude Enterprise, and our API jobs never chose a version. A teammate did publish into it yesterday. Related?**

That publish explains it. With content scanning on, when a member or an administrator publishes a version into an unpinned organization-owned plugin, two things happen once the publish goes through: the version becomes the one members are served, and the plugin is pinned to it.

The pin changes how later releases behave. A new version from the Plugins API or a Git synchronization is now stored and advances `latest_version_id`, but it isn't served until someone chooses it. You can't unpin the plugin. To move members to another version, choose it with `POST /v1/organizations/plugins/{plugin_id}`.